**Q: How wide is a reopen past sec-default in Claude Code?**

A reopen happens when an organization's plugin seated above the sec-default mod calls `next.to(e, "user")`, which skips sec-default. It is as wide as the opener's hooks that spell that call, judged by pattern: the host reads their matcher and door over the dispatch as raised. Conditions inside a hook are not checked, so a mod sharing the hooks worker can cause the reopen there whether or not the hook took the branch. If a member above rewrites the argument into such a matcher, the call fails in the opener's hook, and the hop and its rewrite go on with the guard in place. A RegExp is not read past 65,536 characters, and the reopen is refused there.